**Omitting `version` in a `predefined_agents` reference**

`version` can be left off a reference in a `predefined_agents` list, the list of other agents under `subagents` or `workflows` in a Claude Managed Agents (beta) `multiagent` block. Such a reference is set to the latest version at that moment and doesn't follow versions that come later. There are two such moments: when the listing agent is created, and whenever an update to the listing agent includes that list.